**Writing the `content` of a first running result**

A first running result is the `tool_result` with `status: "running"` that makes a call async on the Claude Messages API. Good `content` for it is short, says that the work is still running, and includes whatever identifies the work, such as a job ID. Text from sources outside the application's control stays out of it.

```json
{ "type": "tool_result", "tool_use_id": "toolu_01", "status": "running", "content": "The build is still running. Job ID: build_42." }
```